**I finished the pK-12 Train the Trainer kit and I'm ready to lead colleagues. What do I do if I want to keep improving my own AI fluency too?**

Go back to AI Fluency for pK-12 Educators. The AI Fluency for pK-12 Train the Trainer kit on Claude Academy equips you to lead other people through the 4D Framework with a deck, a facilitator guide and a learner workbook. For deepening your own practice, AI Fluency for pK-12 Educators is the place to return to, and you can revisit it at any time, whether that is before your first workshop or well after it.